`/v1/organizations/plugins/{plugin_id}/installation_settings` endpoints in the Claude Enterprise Plugins API work only for organization-owned plugins. A member-owned plugin has shares instead, and these endpoints answer `404` for it. Where the path ends in `{target}`, the value must be the literal `organization` or a group's `rbac_group_` ID; anything else returns `400`. Setting a group that the organization cannot see in `GET /v1/organizations/rbac_groups` (scope `read:rbac_groups`) also fails, with `404`.